Claude Code settings downloads are records that Anthropic keeps when Claude Code, running outside Claude Desktop, downloads settings in an Enterprise Admin Console deployment. A record holds the user's Claude account ID, the time, and the Claude Code version. Anthropic stores them while the **Report desktop usage to this organization** switch is on, for users whom the organization allows to sign in from Claude Code. The sign-in and the switch are both off by default. Each record is kept for 365 days.